Priya leads quality assurance for a small team that ships a mobile banking app, and her testers already rent real phones through Kobiton. She wants to check devices and test outcomes from inside Claude instead of switching tools all day. The Claude marketplace lists a plugin called Testing for this purpose. Its listing describes it as a way to "Connect to Kobiton mobile testing platform - manage devices, run automation suites, and view test results." The plugin includes a Kobiton connection that talks to api.kobiton.com, which is the address Claude reaches to work with the platform. Priya can add it from the plugin's marketplace page with the Add to Claude button, which opens in a new tab.